**Our platform doesn't offer mid-conversation system messages. Are we stuck with long silences from Claude Fable 5.2?**

No. The harness technique, which appends a reminder after several silent tool-calling steps, needs mid-conversation system messages, but there is a fallback that needs only the system prompt. Add this sentence:

```text
Every few tool calls, give the user a one-line update on where things stand.
```

In Anthropic's testing on workflow automation tasks, that line cut most long silent stretches. It is also the option to use when you can't add the reminder in your harness. Roll it out in new conversations only: on Claude Fable 5.2, resuming a stored conversation after changing `system` can fail the prefix check, which returns a 400 error.